Hana designs the activity feed for a legal-research assistant built with the TypeScript Agent SDK. The feed lists every tool call on its own line, and lawyers scroll past dozens of them. She would like to fold a group of calls under one readable sentence.

`SDKToolUseSummaryMessage` is a summary of tool usage in a conversation. Its `type` is `"tool_use_summary"`, so it is recognized by `type` alone and has no `subtype` field.

```typescript
type SDKToolUseSummaryMessage = {
  type: "tool_use_summary";
  summary: string;
  preceding_tool_use_ids: string[];
  uuid: UUID;
  session_id: string;
};
```

When a message of this type appears in the stream, Hana's code can use the `summary` string as a heading and collapse the rows whose IDs appear in the `preceding_tool_use_ids` array beneath it. Every field of the type is required.